Volunteers at a genealogy society have scanned old town registers, and a developer is planning where to keep them so that Claude can answer family-history questions. One scan weighs 620 MB, and the whole collection comes to roughly 300 GB. She also wonders whether stored scans vanish after a while.

The Claude Files API, which stores uploads that Messages API requests reference by `file_id`, has two size limits. A single file can be at most 500 MB, so the 620 MB scan is too large as it stands and must be reduced or split. Total storage is 1 TB per organization, which leaves room for 300 GB. A stored file remains until it is deleted, or until its expiry passes if one was set at upload. Registers uploaded without an expiry stay in place. The Files API is not available on Amazon Bedrock or Google Vertex AI.